**Will archiving an environment kill the jobs that are still using it?**

We have several long Claude Managed Agents sessions in flight, and I've been waiting for all of them to finish before archiving their environment. It's been two days. Is the wait necessary?

**Answer:** No. Archiving a Managed Agents environment (`POST /v1/environments/{id}/archive`) leaves existing sessions alone, and they keep running. The effect falls on sessions that don't exist yet: none of them can reference the archived environment. So the thing to check first is whether any code still passes that ID as `environment_id` when creating sessions, and to point it at another environment. Be sure before you make the call, because the environment becomes read-only and cannot be unarchived.